**Q: As far as I remember, `.with_raw_response` hands back the same class whether the client is sync or async. Can one type hint still cover both in `anthropic` 1.x for Python?**

That memory fits 0.x, where both clients returned `LegacyAPIResponse`. In the `anthropic` Python SDK 1.x the class depends on the client: `.with_raw_response` gives `APIResponse` on sync clients and `AsyncAPIResponse` on async clients. Wherever you import or annotate with `anthropic._legacy_response.LegacyAPIResponse`, switch to `anthropic.APIResponse` or `anthropic.AsyncAPIResponse`, whichever matches the client that produced the value.

```python
import anthropic

def log_sync(raw: anthropic.APIResponse) -> None:
    print(raw.status_code)

def log_async(raw: anthropic.AsyncAPIResponse) -> None:
    print(raw.status_code)
```

The two classes also differ in use: body reads such as `parse()` and `text()` are coroutines on the async one.